At a toy manufacturer, a tool finds Claude Enterprise projects left over from last season's product line and, after a designer approves, removes them. The search part runs on several machines, while the removal part runs on one.

Claude's Compliance API handles both jobs, and a workflow that reads and deletes should use two Compliance Access Keys with separate scopes:

- The search workers get a key with `read:compliance_user_data`.
- The removal worker gets a key with `delete:compliance_user_data`.

With this split, a read key that leaks from any search machine cannot delete data. The separation matters because `delete:compliance_user_data` removes user chats, files, projects and code artifacts permanently.

A tool that never deletes should not hold the delete scope at all. An eDiscovery tool that only reads chats and files, for example, does its work without `delete:compliance_user_data`.